Working with shipping-platform contracts through Claude takes a set of tools prefixed `contracts_scp_`. A new contract is made with `contracts_scp_post_create_contract`, changed with `contracts_scp_patch_contract` and removed with `contracts_scp_delete_contract`. For reading, `contracts_scp_get_all_contracts` lists the contracts, `contracts_scp_get_specific_contract` fetches one, and `contracts_scp_get_all_contracts_schemas` gets the contract schemas. These six tools are part of the Sendcloud plugin in the Claude marketplace.